# Troubleshooting: it works in my terminal but not in a Claude Code background session

Background sessions, managed in Claude Code's agent view (`claude agents`, research preview), are local: they run on your machine, are preserved across sleep, and stop when the machine shuts down. Being on the same machine doesn't give them everything your terminal has.

## Symptom: `Operation not permitted` on macOS

**Cause.** The background session host is a separate process on macOS. It requests access to protected locations, including `~/Desktop`, `~/Documents`, and `~/Downloads`, independently of your terminal.

**Fix.** In System Settings, grant access under Privacy & Security > Files and Folders, or turn on Full Disk Access for the entry. In both lists the entry is labeled either Claude Code or with the path or file name of the `claude` binary, and that file name may be just a version number like `2.1.316`.

**If it recurs.** When the error returns following a Claude Code update, check the list for a new entry, for instance one carrying the new version number. Grant access to it if it's there.

## Symptom: `No LLM gateway`

**Cause.** The session wasn't given your gateway `ANTHROPIC_BASE_URL`, which makes its requests fail. Claude Code withholds the value when you dispatch, wake, or restart a session from a directory other than the folder the message names. Using `@<repo>` to dispatch into a repository can produce it, as can running `claude attach` on a stopped session from a different directory.

**Fix.** The session needs `claude respawn <id>`, and the preparation depends on whether the gateway is exported in your terminal or set in project settings.